An interior design studio has accumulated dozens of abandoned Claude Enterprise add-ons. A developer plans a script that saves a copy of each stale one and then deletes it.

The Plugins API fits, with two dedicated Enterprise Admin API key scopes. `read:plugins` reads plugins and their settings and downloads plugin files, which covers the backup. `write:plugins` uploads plugins and versions, chooses which version members are served, changes installation settings, and deletes plugins. The write scope doesn't cover read endpoints, so the primary owner must select both:

```text
read:plugins
write:plugins
```

Deletion under `write:plugins` extends to members' personal plugins. A loose rule such as "remove anything unfamiliar" could wipe out a plugin that a designer built for herself, so the script should delete from an explicit, reviewed list.